Governance, Spend and Visibility are three consecutive parts of the Claude Academy course "Deploying Claude Enterprise with confidence". Governance has a single lesson, "Governing customizations". Spend has two lessons, "Spend caps" and "Managing spend". Visibility also has two, "Visibility: what you can measure" and "Adoption signals". That makes five lessons across the three parts.